**Adding handles to an MCP server: the two changes**

Handles are added to an MCP (Model Context Protocol) server by changing code in two places. A handle is an ID that identifies a saved record across Claude's tool calls. First, each tool that creates a new record generates a unique ID, saves the record under that ID and returns the ID to Claude. Second, each tool that reads or changes the record takes the ID as an input and uses it to find the record. On a room booking server, `create_event` returns an `event_id`, and `add_room` accepts `event_id` as an input.